A payroll software team swaps in a fresh CRM key every month with a scheduled job. The job created the entry itself and has worked for half a year. This month it fails, shortly after an administrator adjusted that entry in claude.ai.

The job calls the Claude Tag API (beta, Claude Enterprise organizations only). Adding a Bundle credential through the API doesn't guarantee that it stays editable there. A change in claude.ai can make it read-only, for example when it gains a setting that the API doesn't have, such as a limit on HTTP methods. The API then can't rotate the secret, and the update returns `400` with `credential_read_only`.

The job should read the credential before each rotation. If `read_only` is `true`, it should alert a person, who makes the change in claude.ai.